**Comparing rnaseq, sarek and atacseq in the nextflow-development skill**

Three nf-core pipelines are supported by nextflow-development, a skill in the Bio-Research plugin of Anthropic's knowledge-work-plugins repository. They differ in input data, pinned version, goal and the columns of their samplesheet, the CSV file that lists the samples.

| Pipeline | Data type | Version | Goal | Samplesheet columns |
|---|---|---|---|---|
| `rnaseq` | RNA-seq | 3.22.2 | Gene expression | `sample,fastq_1,fastq_2,strandedness` |
| `sarek` | WGS/WES | 3.7.1 | Variant calling | `patient,sample,lane,fastq_1,fastq_2,status` |
| `atacseq` | ATAC-seq | 2.1.2 | Chromatin accessibility | `sample,fastq_1,fastq_2,replicate` |

The rnaseq and atacseq sheets share their first three columns and differ in the fourth, which is `strandedness` for rnaseq (set to `auto` in the skill's example) and `replicate` for atacseq. The sarek sheet has six columns. Its example places a tumor sample and a normal sample under one patient, with status 1 for the tumor and status 0 for the normal. All the example sheets give FASTQ locations as absolute paths.

When the data type is unclear, `python scripts/detect_data_type.py /path/to/data` can detect it. Pipeline selection remains a decision point, and Claude is instructed to confirm the choice with the user first.

The three pipelines share one requirement. Each must pass a run of the nf-core test profile, which validates the environment on small data, before real data is processed. The commands follow one pattern and vary by name, version and output directory:

```bash
nextflow run nf-core/rnaseq -r 3.22.2 -profile test,docker --outdir test_rnaseq
nextflow run nf-core/sarek -r 3.7.1 -profile test,docker --outdir test_sarek
nextflow run nf-core/atacseq -r 2.1.2 -profile test,docker --outdir test_atacseq
```